A developer is building a video editing assistant in which Claude can trigger a final render through a custom tool. Renders take several minutes, and the chat freezes for the whole time because the application holds back its reply to Claude until the file exists.

Async tools on the Claude Messages API fit this case. With them, the application answers the slow tool call right away, and Claude keeps working. The immediate answer is a `tool_result` block whose `status` is `"running"`. When the render is ready, the application sends the tool's actual result in another `tool_result` block for the same call.

The application also has to declare the wait tool in `tools`. Claude calls that tool when it has nothing else to do or say until the render's result arrives.